After a gardening advice bot built on Claude quoted a dubious forum about pruning, its developer added a grading rule that fails any answer linking to that forum. The following week the bot quoted an equally dubious blog and scored full marks.

The rule captured one instance of a wider concern. In an eval for a Claude app, each criterion in the rubric, the list that outputs are graded against, should be generalized to the principle behind it. A request such as "it shouldn't cite Wikipedia" is written as "cites credible sources" instead of hard-coding one domain.

The gardening rule gets the same treatment. The developer asks what the forum ban was meant to protect, finds that it was the credibility of the advice, and replaces the ban with "cites credible sources." The judge can then penalize the forum, the blog and sites nobody has listed.